**Portability checklist for an application built on the Claude SDK tool runner**

Use this list before shipping one Claude application to customers on several clouds. The tool runner is the beta SDK helper that executes tools when Claude calls them.

1. **Name the API that the application uses.** Tool runner support is stated separately for the Messages API and for Managed Agents.

2. **If it is the Messages API, check the target against this list.** The tool runner works in beta, for all models, on:
   - the Claude API
   - Claude Platform on AWS
   - Amazon Bedrock
   - Amazon Bedrock (bedrock-runtime)
   - Claude Models on Google Cloud (Anthropic managed)
   - Claude Models on Google Cloud (Google managed)
   - Microsoft Foundry

3. **If it is Managed Agents, expect a shorter list.** Only the first two entries above, the Claude API and Claude Platform on AWS, carry tool runner support for Managed Agents, again in beta and for all models.

4. **Treat Google Cloud and Microsoft Foundry targets as Messages API targets.** On Foundry, the beta Messages API entry is the only one for the tool runner. The same holds on Google Cloud, whether the Claude models are Anthropic managed or Google managed.

5. **Confirm the language.** For custom tool calls in a Managed Agents session, the session tool runner ships in the Python, TypeScript and Go SDKs. The general tool runner is offered more widely: Python, TypeScript, C#, Go, Java, PHP and Ruby. The Rust SDK has no tool runner, and the PHP tool runner does not currently stream.

An application that must run on both the Claude API and Microsoft Foundry passes the checklist with a Messages API design.